A corporate caterer receives an email from a prospect saying "we're moving forward." She asks Claude to update HubSpot and wonders whether the sale will now be marked as won.

The `crm-autopilot` skill in Anthropic's small-business plugin tells Claude not to change `dealstage`, the field holding a deal's pipeline stage, based on email language like this. Customers also use the phrase about moving forward with an evaluation or a procurement step, owners have context the skill lacks, and auto-advancing a stage is destructive to the pipeline. Claude is to flag the email as possible evidence, state the current stage, and hold the write. The skill's example ends:

> Current stage is "Proposal Sent." Do you want to advance it? I won't change stage without your explicit go-ahead.

The caterer's deal stays where it is until she says to move it.